In a `cold-call-prep` drill, part of the Law Student plugin in Anthropic's claude-for-legal repository, a wrong answer is not met with the right one. The skill instructs Claude to withhold the answer, ask a narrowing question such as "What facts does the court rely on?", and walk the student toward it. A student who is stuck gets a still narrower question, for example: "Before we go to the holding — what's the procedural posture?"